High-Volume Meeting Platform is a use case in the Zoom plugin, a partner-built Claude plugin kept in Anthropic's knowledge-work-plugins repository on GitHub. It covers the design of a distributed system that creates large numbers of Zoom meetings. The design goal is that meeting state stays accurate under three conditions: retries, delayed webhooks and partial outages. The file lives at `partner-built/zoom-plugin/skills/general/use-cases/high-volume-meeting-platform.md`.